`medium` and `low` are two effort settings that Anthropic measured against the default for Claude Fable 5 on WideSearch, DeepWideSearch, BrowseComp and GDPval. Effort is the Claude Platform lever that trades spend for intelligence on each request.

- `medium` matched the default's accuracy at about 70% to 87% of the default's cost.
- `low` took a third to a half off the cost per task and gave up 1 to 3 points.

These results are a guide and need confirming on your own tasks.